**Self-test: true or false about setting up the Anthropic Java SDK**

**1. A cloud platform artifact replaces `anthropic-java` in the build.**
False. The matching artifact is added beside `anthropic-java`, at the same version. The choices are `anthropic-java-vertex`, `anthropic-java-bedrock`, `anthropic-java-foundry`, `anthropic-java-aws` and `anthropic-java-google-cloud`, and the last of these is in beta.

**2. A team on Claude Platform on AWS should add `anthropic-java-bedrock`.**
False. That platform is matched by `anthropic-java-aws`, a distinct artifact, which likewise sits next to `anthropic-java` and shares its version.

**3. The SDK can accept an API key passed directly in code.**
True, with a limit. The builder takes one:

```java
AnthropicClient client = AnthropicOkHttpClient.builder()
    .apiKey("your-api-key")
    .build();
```

This form is only for situations where a specific key must be injected. Otherwise `AnthropicOkHttpClient.fromEnv()`, which resolves credentials from the environment, is preferred, and keys should not be hardcoded.

**4. A key that is not scoped to one workspace can still be read from the environment.**
True. The builder combines `fromEnv()` with a header that names the workspace:

```java
AnthropicClient client = AnthropicOkHttpClient.builder()
    .fromEnv()
    .putHeader("anthropic-workspace-id", "wrkspc_...")
    .build();
```

The header's name is `anthropic-workspace-id`, and its value is the workspace id.

**5. A newly launched model cannot be called until a `Model.*` constant exists for it.**
False. The typed constants do trail model launches, but `MessageCreateParams.builder()` has a `.model(String)` overload that works for every model id. Writing `.model("claude-opus-5-6")` selects Claude Opus 5.6 with no constant involved.